Reporting seconds next to dollars is the practice to follow when a Claude API workload cares about response time as well as spend. A dollar figure alone hides the fact that some savings make the work slower. The main case is batch processing, which counts as a free win because output quality is unaffected yet still delays results; another is re-running failed tasks at higher effort.